An intern at a recruiting startup is wiring up a button that produces a Verification Portal link for a client company on Claude Platform on AWS. He has the client's email address and its row number in the startup's own database, and he is unsure which of them identifies the client in the request.

Neither one does. The Create Enrollment URL endpoint in the beta User Profiles API has a single path parameter, `user_profile_id`. It is a string holding the ID of the user profile for which the enrollment URL is created, and it has the form `uprof_...`.

```
POST /v1/user_profiles/{user_profile_id}/enrollment_url
```

He needs to look up the client's `uprof_...` value and put it where `{user_profile_id}` stands. The resulting enrollment URL sends that profile's end customer to the Verification Portal. On the Claude API, he would create an action URL instead.